`requires_action` is the session-level `stop_reason` in Claude Managed Agents when one thread is waiting on a tool ask, such as a tool confirmation or custom tool result, while another thread is paused at the budget cap. The session does not report `budget_reached` in this mixed state. Answer the ask as you ordinarily would, since settling it does not trigger a model request.